**How to size a long-document request for Claude Opus 4.6**

1. **Estimate how much text fits.** Claude Opus 4.6 has a context window of 1M tokens and takes text and images as input. It predates the current tokenizer, which arrived with Claude Opus 4.7, so 1M tokens holds about 750k words on Claude Opus 4.6.

2. **Do not reuse that estimate on the current tokenizer.** There, 1M tokens corresponds to roughly 555k words or 2.5M Unicode characters. Identical text consumes more tokens. A 650k-word corpus is under the estimate for Claude Opus 4.6 and over the estimate for the current tokenizer, even though both windows are labeled 1M.

3. **Pick the API by output length.** The response is text, capped at 128K tokens on the synchronous Messages API. For anything longer, use the Message Batches API with the beta header `output-300k-2026-03-24`, which raises the cap to 300K tokens.

4. **Check that other models in the pipeline accept the header.** Apart from Claude Opus 4.6, the 300K batch output beta covers Claude Opus 5.5, Claude Opus 5, Claude Opus 4.8, Claude Opus 4.7, Claude Sonnet 5.5, Claude Sonnet 5, Claude Sonnet 4.6, and Claude Haiku 5.5.

5. **Budget for prompt caching if the document is reused across requests.** On Claude Opus 4.6, writing to the cache costs $6.25 per million tokens at the 5-minute duration or $10 at the 1-hour duration. Reading from it costs $0.50 per million tokens, a tenth of the model's $5 input price. For a 500K-token document, that is $5.00 for a 1-hour write and $0.25 for each read.